Paycor WISE Assistant is a plugin listed in the Claude plugin marketplace on claude.com. It brings WISE Assistant, Paycor's AI-powered assistant, into Claude. According to the listing, the assistant helps users in three ways: it helps them complete common Paycor workflow tasks, find workforce insights, and get answers to HR and payroll questions. The listing sums up the plugin with the line "Bring the intelligence of Paycor WISE Assistant into Claude."